**Q: A company uses Claude through our product but has no contract with us. If their name is on Anthropic's list, they qualify for EFS, right?**

They don't. For Enterprise Frontier Safeguards (EFS) on Claude Platform, a customer can be eligible only if they have a direct agreement with you, the platform. Anyone lacking that agreement is treated as a customer without EFS, so a match on Anthropic's eligibility list doesn't help them.

There can also be a check that comes ahead of the list. If your platform has eligibility criteria that Anthropic approved in writing, apply those criteria first, and match against the eligibility list afterward.